The Primary Owner of a design agency's Claude Team plan keeps hearing Claude's spoken replies across the open-plan office and wants them switched off for everyone, while still letting people speak their prompts. On Team and Enterprise plans, an Owner or Primary Owner can turn off voice mode, the two-way spoken conversation feature, for the whole organization in Organization settings > Capabilities. One side effect matters for the agency's developers: the same switch also turns off voice calls in Claude Code, where people talk to Claude during a coding session. Two features stay on. Dictation, which converts speech into typed prompts, is not turned off, and neither is read aloud. Staff can therefore keep dictating after the change.